# Decision Guide: Where to Look and How to Reply in an html-plan Page

The html-plan community plugin presents an implementation plan as an HTML page with three levels of detail below its Title. This guide matches what you want to the part of the page that provides it.

**Choosing a level**

- To learn what changes for a person, open level 1. It answers "What can someone now do or see?" and appears as a UI mockup or a state machine.
- To understand the mechanism, open level 2. Its question is "How does that work?", and it is drawn as a call stack, a schema or a snippet.
- To locate the work, open level 3. It answers "Where?" by showing the code.

**Finding what still needs attention**

Decisions in the plan are numbered. When you are unsure which ones remain unopened, use the button at the bottom of the page, which has a label like "3 to answer". It takes you to the next decision that you have not opened.

**Choosing a way to reply**

- Where the plan offers options, pick among them.
- Where a schema needs changing, edit it.
- Where you have a remark about a claim or a line, comment on it. Any claim or line accepts a comment.

Whichever of these you use, the ending is the same. You press **Respond** and then paste the one answer back to Claude.